**Why a Claude Enterprise MCP tunnel's setup token is short-lived**

An MCP tunnel stack includes a proxy, `mcp-proxy`, which needs a server certificate issued by a certificate authority (CA) that the tunnel trusts. With the **Setup token** certificate option, the stack's setup component creates both the CA and the certificate, then uses an Owner's setup token to add the CA to the tunnel through the tunnel certificate API, which is in beta.

That token is powerful. For as long as it is neither revoked nor expired, whoever holds it can add a CA to the tunnel or revoke one. It is also unnecessary once setup has passed, since neither the running install nor its certificate renewals use it. The right moment to revoke it is therefore immediately after setup succeeds. An Owner does this in claude.ai, under **Setup tokens** on the tunnel's page.

Revocation stops future use but undoes nothing: a CA that the token already added stays on the tunnel. Each setup token therefore gets one audit. The engineer prints the CA fingerprint of every install of the tunnel, counting installs that are stopped and installs that share a cluster or host. On Helm, each install is addressed by its own name and cluster context, and on Docker Compose by its own deployment directory. The Owner compares those fingerprints with the **Certificates** list on the tunnel's page. A host added beside an existing one uses the first host's CA, and a forward proxy's CA is not expected among the tunnel's CAs.

When a listed CA matches nothing anyone knows, the engineer and an Owner follow the procedure for revoking an unused certificate. It begins by ruling out an old CA that some install still serves. A CA that is still unexplained afterward calls for the compromised-tunnel response, even when the Owner has already revoked it.